Five times the per-token price is what a very long prompt pays on Claude Haiku 5.5. Input rises from $0.10 USD to $0.50 USD per million tokens, and output rises from $0.50 USD to $2.50 USD per million tokens. The jump happens only when the prompt is over 100,000 tokens; a prompt of that length or shorter keeps the lower rates. Anthropic calls the higher set long-prompt prices.